Handing a task to Claude in Slack does not end a person's involvement. If the work needs a different direction, the user can steer Claude, and if something is mistaken, the user can correct it. This ability to guide delegated work is part of Claude Tag, Anthropic's product for teams that tag Claude in their Slack workspace and delegate in the open.